**Testing password reset without a real database or mail sender**

To check a password reset request in isolation, a test can replace the user lookup with a stub and the email method with a mock, then confirm that the mock ran once. The sample tests in Anthropic's guide "Scaling agentic coding across your organization" do this with `patch.object` and `assert_called_once()`. The `auth_system` object comes from a `@pytest.fixture` whose database connection is a `Mock()`, and expected errors elsewhere in the file are caught with `pytest.raises(...)`.

```python
with patch.object(auth_system.db, 'get_user_by_email', return_value=mock_user):
    with patch.object(auth_system, '_send_reset_email') as mock_send:
        result = auth_system.request_password_reset("user@example.com")
        assert result['success'] == True
        mock_send.assert_called_once()
```